# How to manage Claude Code plugins from version 2.1.268

Version 2.1.268 of Claude Code changed all three places where plugins are managed: the command line, the `/plugin` menu and the VS Code extension.

**From a script**

1. Add `--json` to the command that makes the change. The release added that option to `claude plugin install`, `uninstall`, `update`, `enable` and `disable`.
2. List the plugins afterwards and read the two fields added to each row, `errorDetails` and `noteDetails`:

```bash
claude plugin list --json
```

3. If the script also checks authentication, note that this output now includes `configDirectory`:

```bash
claude auth status --json
```

**From a terminal session**

1. Open `/plugin`.
2. Install, enable or disable the plugin.
3. Close the menu. The change takes effect at that moment, and running `/reload-plugins` afterwards is no longer needed.

**From VS Code**

Use the Manage plugins dialog. It applies installs, enables, disables and uninstalls to sessions that are already open, with no restart.

The same release gave keyboard and screen reader users of the extension two further tools. The command "Claude Code: Focus last message" moves keyboard focus to the newest message in the conversation. When you create an always-allow permission rule, the Left and Right arrow keys change where the rule is saved.